Rillet, according to its plugin listing in the Claude marketplace, "runs on live data, not synced snapshots". The listing gives the consequence as well: users get a real-time view of their books. The statement appears in the description of the plugin that connects Claude to a user's Rillet general ledger, and it is the listing's own claim about how Rillet works.